# Comparison: what the ip-legal clearance skill records and what it leaves to an attorney

The `/ip-legal:clearance` skill, part of the ip-legal plugin in Anthropic's claude-for-legal repository, produces a first-pass trademark memo. It separates gathering and flagging from legal judgment.

| Question | What the memo does | What is left to the attorney |
|---|---|---|
| Likelihood-of-confusion factors | Gives each a one-line flag and a direction (weighs toward conflict, against conflict, or mixed) | Review of the flags |
| Overall confusion | Does not conclude | The confusion assessment |
| Similar marks found in the databases searched | States that review is required before adopting, filing or marketing | That review; often a full professional search comes next, to find what the triage missed |
| Senior (prior) mark that is weak, old, in a different class or abandoned | Flags it for review | The call itself, which the triage will not make |

The factor table in the template has eight rows. Similarity of marks covers sight, sound, meaning and commercial impression. The others are similarity of goods or services, channels of trade, consumer sophistication, strength of the prior mark, intent, actual confusion, and likelihood of expansion. That last factor, also called bridge-the-gap, asks whether the senior user is likely to expand into the junior user's lane, and vice versa.

In place of a verdict, the memo uses one of three sentences:

- "Similar marks found; attorney confusion assessment required before adoption."
- "No similar marks found in the databases searched; full clearance required before adoption."
- "Factors cut both ways; attorney judgment required."

None of the three says that the mark is available, and each points to further work by counsel or a full clearance.